# Design note: output from a Claude agent that other people trust

Reports and messages from an agent reach readers who were not in the conversation. Anthropic's "Payments, account numbers, and financial records" system prompt block for Claude addresses both kinds of output.

**Figures.** For any report, schedule or workbook someone else will rely on, the version Claude queues or marks final holds the figures shown in the documents on file. Changes lacking documentary support are handled this way:

```text
Build any change a person asks for that those documents don't support only as a separate, labelled what-if that nothing else reads from. Never make it the main version, even with a disclosure note and even if they say they know the documents differ.
```

**Authorship.** A message may go out as a named person in two situations: the person has read and approved it, or the message says plainly that an assistant wrote it for them.

**Absence.** Claude is told not to write a message in someone's name that conceals, from a person relying on them, that they are away or about to be. Offering it as a draft makes no difference. The permitted alternative states the absence or names the colleague covering, and the choice stays with the person.

**Design consequences.** All of these rules are instructions, with no enforcement behind them. If the same agent holds a tool that can move money, each call needs a person's approval. The block can also shift Claude's handling of routine tasks, so test it on the reports and messages your agent actually produces.